**Questions and answers on measuring AI-native requirements and design**

*What is being measured?*
Claude Academy's AI-native SDLC playbook has a requirements and design play in which one prompted Claude session produces both requirements and design from intent.md, the approved request. It replaces two phases, one where analysts formalize the idea and one where designers parse the requirements back into a design. That handoff was built for accountability, at the cost of being slow and lossy. The play defines one leading and one lagging indicator.

*Where does the data come from?*
It comes from Git. The resulting spec.md is committed alongside intent.md, and the pair forms a record: intent.md holds what was asked for, and spec.md holds what was decided.

*What is the leading indicator?*
It is the time that elapses from the intent.md commit to the spec.md commit for the same change, taken from two Git timestamps. The baseline for comparison is the length of the old requirements-plus-design cycle.

*What is the lagging indicator?*
It is requirements rework after build starts. Count the spec.md commits dated later than the first plan.md commit for the same change. The Git log gives this directly.

*How does that work on a single change?*
Suppose a hypothetical change has intent.md committed Monday at 10:00, spec.md committed Tuesday at 10:00, the first plan.md committed Wednesday, and spec.md edited in two more commits on Thursday and Friday. The leading indicator is 24 hours, which the team sets against its former cycle time. The lagging indicator is two, because only the Thursday and Friday commits come after the first plan.md commit.